An organization may want to cap what developers spend in Claude Code, restrict how fast they send requests, or keep a log entry for every model request. Developers can bypass Enterprise Admin Console settings without administrator access, and they can stop OpenTelemetry export on their own computers. For budgets, rate limits and per-request logging with Claude Code in the terminal, use an LLM gateway.